An account manager at a software company uses Claude to prepare for client calls. Her company keeps its customer intelligence in Gainsight's Staircase AI, and she wants Claude's work to draw on current information about her customers instead of general knowledge. She wonders whether anything connects the two.

The Claude marketplace lists a plugin for this purpose, called Gainsight (Staircase AI). Its tagline is "Power AI Workflows with Customer Context." The plugin brings live customer intelligence from Gainsight's Staircase AI into Claude, which matches her wish for information that is current.

To get it, she opens the listing at https://claude.com/marketplace/plugins/gainsight-staircase-ai and selects "Add to Claude," a link that opens in a new tab.